**`synthetic_marker` messages have no model**

`synthetic_marker` is the `provenance.type` of records that the Compliance API local session messages endpoint (Claude Enterprise) creates itself. No model produced them, so `model` is `null`. One example replaces the system prompt; another is placed where the client rewrote or compacted its history mid-session. An abridged system prompt marker:

```json
{
  "role": "user",
  "model": null,
  "provenance": { "type": "synthetic_marker" },
  "content": [
    { "type": "text", "text": "[system prompt content not shown]", "truncated": true }
  ]
}
```